Stream handlers that ignore the payload of `content_block_start` and wait for deltas work for ordinary `thinking` blocks, which begin with an empty `thinking` string. One kind of reasoning block in a Claude API stream defeats that approach, because its start event already contains the complete block. An estimated token count may come after it. The block is `redacted_thinking`, the text-free, encrypted form that the API can return when part of the reasoning is redacted for safety.